On Monday morning, a growth manager at a language-learning company sees that Google Ads results have fallen across the whole account. No single campaign stands out, and there are too many to investigate one at a time without some order of attack.

The Google Ads Optimizer plugin by Automations.app, listed in the Claude marketplace, has a skill for this case called `google-ads-audit`. According to the listing, it either runs a Google Ads audit or triages an account-wide performance drop, and it prioritizes fixes across campaigns. The manager's situation is the second use: a drop that affects the entire account and needs sorting by urgency.

The plugin works from exports or authorized read-only reports, so the manager would supply account data in one of those forms. The same skill also serves for a general audit when no drop has occurred.